Two partners in an interior design firm keep their paperwork in a shared workspace and want their tax materials to land there. The tax-prep skill in Anthropic's small-business plugin follows the owner's stored output preference, and for docx, md, notion or canva it delivers the same content in that form. A docx or md preference produces a DOCX or markdown file. A notion preference produces a Notion page created via the connector, at a named destination and never overwriting. A canva preference produces a Canva Doc created via the Canva connector, as a new design each run, named with the date, with tables turned into lists. If the partners chose Notion or Canva but it is not connected, Claude falls back to the visual artifact, an HTML cover page for the accountant packet, and says that the missing connection is the reason.